In a homework-help app, a lead agent delegates science questions to a helper. The helper has a page-reading tool, yet every fetch fails with `url_not_allowed`, even for sites on the helper's own approved list.

The cause is how multiagent Claude Managed Agents sessions layer `allowed_domains`. The allow-list of the helper (a roster agent) intersects with the allow-list of the lead (the coordinator). Here the coordinator's `web_fetch` allows only `example.com` and the roster agent's allows only `arxiv.org`. The lists are disjoint, so no host passes both. The tool remains available, every call fails with `url_not_allowed`, and the tool description tells the model about this state.

A roster agent's allow-list should stay inside the coordinator's. The developer adds the host to the coordinator's entry:

```json
{ "type": "web_fetch", "name": "web_fetch", "enabled": true, "allowed_domains": ["example.com", "arxiv.org"] }
```